Marta leads a platform team that runs several Model Context Protocol (MCP) servers. Two of them ask the connected client application to generate text with an LLM and send the answer back. While planning next year's roadmap, she wants to know whether that mechanism is a safe thing to keep building on.

The mechanism is MCP sampling, the `sampling/createMessage` method, and it is deprecated as of protocol version 2026-07-28 under SEP-2577. The deprecation covers both the request type, `CreateMessageRequest`, and its parameter type, `CreateMessageRequestParams`.

Deprecated does not mean already removed. Sampling remains in the MCP specification for at least twelve months, and it is tracked in the deprecated features registry. For Marta's plan, her two servers rely on a feature that is still specified for now but whose guaranteed lifetime is that twelve-month minimum.